**Q: How does policy-redraft handle matters? I'm in-house, but a colleague works matter by matter.**

The policy-redraft skill in the regulatory-legal plugin of anthropics/claude-for-legal checks `## Matter workspaces` in the practice-level CLAUDE.md. If `Enabled` is `✗`, the default for in-house users, it uses practice-level context and the matter machinery stays invisible. If workspaces are enabled but no matter is active, Claude is to ask which matter this is for, and the user either says `practice-level` or runs:

```
/regulatory-legal:matter-workspace switch <slug>
```

With an active matter, the skill loads that matter's `matter.md` for context and overrides, and writes outputs to:

```
~/.claude/plugins/config/claude-for-legal/regulatory-legal/matters/<matter-slug>/
```